The `read` tool, part of the agent toolset in Claude Managed Agents (beta), is what repository skill discovery depends on. Repository skills are skills kept under `.claude/skills` in a GitHub repository that a session mounts. Because `read` is enabled by default, discovery's tool requirement is met unless someone turns it off. An agent whose `read` tool has been disabled does not load repository skills.